# Two moments without a second chance in a Claude API key's life

A Developer API key is the secret that application code uses to call Claude through the Claude API. Creating one in the Claude Console is quick, but two points in the process can't be revisited.

The first is the **Expires** setting in the **Create key** dialog, which determines how long the key lasts. Once the key exists, that value is locked. A team that picks a short lifetime for a trial and later decides to keep the project running can't go back and lengthen it, so the expected duration of the work deserves thought before the key is made.

The second comes right after creation, when the Console displays the full key. It does so a single time. The developer should copy the value at that point and put it somewhere safe, a secrets manager being one suitable place. Someone who closes the screen without copying, or who later misplaces the value, has to create a new key.

That remedy depends on being allowed to create keys at all. The ability is tied to a person's role, which is worth confirming before starting. When the **Create key** button is absent or disabled, there are two possible explanations to check: the role may not permit key creation, or an organization admin may have turned key creation off. A developer in either position who loses a key can't simply click through the dialog again, which makes careful storage more important.

The Console is where these creation steps happen. For managing Developer API keys, Claude Platform also offers the Admin API.